**Q: I work at a small agency and I'm curious whether anyone in insurance is really using Claude. Does Anthropic have an example of a brokerage doing it?**

Newfront is the example Anthropic gives in its guide to Claude for the financial industry, which links to a case study titled "Newfront modernizes insurance experiences with Claude." Anthropic's summary of that case study describes Newfront as a modern insurance brokerage and names two uses. Newfront uses Claude to automate tedious insurance tasks, and it uses Claude to provide instant support to its 20% market share of US unicorn startups. That 20% figure comes from Anthropic's summary and refers to Newfront's share among unicorn startups in the US specifically.